Someone who wants a leveraged buyout (LBO) model for a private equity (PE) acquisition will find a slash command for that job in anthropics/financial-services, Anthropic's GitHub repository of agents, skills and data connectors for financial-services workflows. The stated description reads "Build an LBO model for a PE acquisition". That command is `/lbo`, part of the financial-analysis vertical plugin, and the file that defines it is `plugins/vertical-plugins/financial-analysis/commands/lbo.md`.